A construction project tool's system prompt tells Claude to look for tools by stringing together every synonym it can think of: permit, license, approval, inspection and dozens more. Some lookups now come back with an error inside an otherwise successful response.

The cause is length. The Claude API's tool search tool accepts regex patterns of at most 200 characters and BM25 queries of at most 500 characters, depending on which built-in variant is in use. A regex pattern over 200 characters produces an HTTP 200 response whose `tool_search_tool_result` block holds a `tool_search_tool_result_error` with the `error_code` `invalid_tool_input`.

The developer should drop the synonym instruction so that patterns stay short, such as `.*permit.*`. The synonyms are more useful as keywords in the tool descriptions, because tool search covers tool names, descriptions, argument names and argument descriptions.